The domain classes of a Java vending-machine platform already carry strict rules about their values. A developer wants to reuse one of them, `RestockOrder`, as the shape of Claude's answer and wonders whether rules that Claude's API can't handle will be quietly adjusted.

In Java they won't be. For structured outputs, which constrain Claude's reply to a JSON schema, the Claude Java SDK derives the schema from the class given to `outputConfig()` and validates it locally. Constraints that the API does not support are rejected by that validation; the SDK does not transform the schema.

```java
StructuredMessageCreateParams<RestockOrder> params = MessageCreateParams.builder()
    .model(Model.CLAUDE_OPUS_5_6)
    .maxTokens(1024)
    .addUserMessage(driverNote)
    .outputConfig(RestockOrder.class)
    .build();
```

`RestockOrder` therefore has to be free of unsupported constraints. The behavior differs from the C#, PHP and beta Go helpers, and from TypeScript's `zodOutputFormat()`, all of which transform the schema.